The employment-legal plugin's cold-start-interview skill, from Anthropic's claude-for-legal repository, has Claude tell non-lawyers that its changed way of working "isn't a disclaimer." The skill presents it as the plugin knowing the difference between its strengths, which are research, organization and structure, and licensed legal judgment about the user's specific situation, which a tool can't give. It closes the point by saying: "A few hours of a lawyer's time at the right moment is usually cheaper than the mistake."